**My understanding is that connecting Claude to Orla doesn't use up an agent seat in my Orla plan. Is that so, and how would I disconnect it later?**

Your understanding is right: a connection made through the Orla connector for Claude takes no agent seat in your Orla plan. Disconnecting is done inside Orla, the bookkeeping service itself. Open the Agents screen there, and you can revoke the connection at any moment.